`pnpm test:ecosystem` is the command that runs the ecosystem tests of the Anthropic SDK for TypeScript, which are small projects that install the packed SDK. With no arguments it builds, packs and runs every project. Names or globs select particular projects, `--list` prints the projects and their known failures, and `--skip-build --skip-pack` reuses the tarball already at `.pack/anthropic-ai-sdk.tgz`.

```sh
pnpm test:ecosystem
pnpm test:ecosystem node-ts-esm 'browser-*'
pnpm test:ecosystem --list
pnpm test:ecosystem --skip-build --skip-pack
```